**Decision guide: built-in search, custom search, and MCP tools**

Tool search in the Claude API keeps deferred tools (those with `defer_loading: true`) out of Claude's context until a search finds them. Two choices shape a setup: who runs the search, and where deferral is configured.

**Who runs the search?**

*Anthropic's servers.* Choose a built-in variant when pattern or text search is enough. `tool_search_tool_regex_20251119` takes Python regex patterns, and `tool_search_tool_bm25_20251119` takes natural language queries.

*Your own code.* Choose a custom, client-side search tool when you want a method the built-in variants lack, such as embedding-based retrieval or semantic search. Your tool replies with `tool_reference` blocks, each naming a discovered tool, and the API expands them into full definitions just as it does for built-in search. Any tool you name needs a definition in the top-level `tools` parameter, normally deferred.

**Where is deferral set?**

| Where the tool comes from | Where `defer_loading` goes |
|---|---|
| A tool definition you write | On that definition |
| An MCP server through the MCP connector, whole server | Once, in the `mcp_toolset` entry's `default_config` |
| An MCP server through the MCP connector, single tool | In the `mcp_toolset` entry's `configs`, per tool |

For MCP connector tools, the flag doesn't go on individual tool definitions. The `mcp_toolset` entry carries it.

**Does deferral cost you tool use examples?**

No. A definition can include `input_examples`, and these work with tool search. At the moment Claude discovers a deferred tool, the API expands those examples together with the rest of its definition.